A freelance developer named Tomás is adding live classes to a yoga studio's iPhone app. Members tap a button and should land in the class as ordinary participants, but he is unsure which call comes first.

The iOS Join/Start Pattern in the Meeting SDK skill of the Zoom plugin for Claude (in the anthropics/knowledge-work-plugins repository) gives attendees a fixed sequence of four steps:

1. Request a short-lived signature from the backend.
2. Initialize and authenticate the SDK, and verify that the callback succeeded.
3. Call join with the meeting number, passcode and display name.
4. Observe meeting status and the user/video delegate events.

Order matters here: the join call comes only after the authentication callback has been confirmed successful. For Tomás, the member's tap triggers the backend request first, and joining is the third step.